**Q: Why are there two edit commands in the memory tool? They look redundant to me.**

They locate the edit in different ways. Both change part of an existing file in Claude's `/memories` directory, and your application runs both for the Claude API memory tool.

`str_replace` searches by content. Claude supplies `old_str`, and that text must appear in the file verbatim and exactly once, or no replacement happens. It suits correcting a line whose wording is known.

`insert` works by position. Claude supplies `insert_line`, and the new text goes in after that line. It suits adding an item at a chosen spot.

The two share one rule: when `path` turns out to be a directory, your handler should return a "file does not exist" error.